**We deployed Claude for Intune to a device group of company iPads. I was going to assign the protection policy to that same device group. That works, right?**

No. Intune app-protection policies can target only user groups, never device groups. The mix-up is understandable, because when you add Claude for Intune as an iOS store app for enrolled company-owned devices, that app assignment accepts either kind of group. The policy is different. On its **Assignments** tab, choose a user group that contains every person who will use Claude for Intune. Also review any excluded groups and make sure none of them removes someone who needs the app. Claude for Intune signs an employee out when no app-protection policy applies to that person.